**`index` on a Python `BetaFallbackState`: save and restore**

`index` exposes the position of the fallback entry that took over under Claude's client-side refusal fallback middleware (beta). Because the state lives in memory only, this value is what you store to keep the position across processes.

```python
saved = state.index

# in another process
state = BetaFallbackState()
state.index = saved
```

TypeScript, PHP, and Ruby also call it `index`. C# uses `Index`, Go has `Index()` and `SetIndex()`, and Java has `index()`.